Setting `behavesAs` or `prefer1m` on a model for Claude Desktop depends on being able to list that model in `inferenceModels`. One kind of gateway rules this out, because its policy's `desktop` block doesn't take `inferenceModels`, so neither per-model setting is available in that policy. This limit applies to a Claude apps gateway.